A car-wash franchise collects feedback through a link printed on receipts. Site managers want a two-sentence digest on their phones quickly enough to act before the next customer pulls in. The backend is written in Python.

Claude Haiku 5.5 at low effort fits time-sensitive summarizing like this. It offers the fastest response times, and `low` is its cheapest and fastest effort level. With the Python SDK, the call is:

```python
client = anthropic.Anthropic()

message = client.messages.create(
    model="claude-haiku-5-5",
    max_tokens=1024,
    output_config={"effort": "low"},
    messages=[
        {
            "role": "user",
            "content": "Summarize this customer feedback in 2 sentences: [feedback text]",
        }
    ],
)
print(next(block.text for block in message.content if block.type == "text"))
```

The customer's comment replaces `[feedback text]`. The last line walks through `message.content`, finds the first block whose `type` is `"text"`, and prints it. The `max_tokens` value of 1024 leaves room for thinking.